A provider relations representative sitting in on a sandbox trial has just watched a reviewer confirm a decision. He wants to read the letter addressed to the clinic, and a colleague wants the record of what was decided.

The Prior Authorization Review Skill, in Anthropic's Claude for Healthcare plugin, keeps these in two separate files. Both are outputs of Subskill 2, Decision & Notification, the stage that finalizes the authorization decision with human oversight:

```
waypoints/decision.json
outputs/notification_letter.txt
```

The final decision record is `waypoints/decision.json`, and that file serves the colleague. The provider notification is `outputs/notification_letter.txt`, which is the letter the representative is after. The folders differ: the decision record sits under `waypoints/` and the letter under `outputs/`. A decision is finalized only after a professional confirms, rejects, or overrides the AI recommendation.